USD 36,587.65 and 22 units came back from QuickBooks for a full quarter (2026-04-01 to 2026-06-30), and the very same result came back for a single month (2026-01-01 to 2026-01-31). Both payloads carried `"period": "This Year"`. The explanation, recorded as Trap 4 in `quickbooks-report-traps.md` in Anthropic's Small Business plugin, is that the tool takes `startDate` and `endDate` but ignores them and always reports year-to-date. The tool in question is `qbo_accounting_get_sales_by_product_summary`.